**A teammate changed a memory while our self-hosted Claude Managed Agents session was running. When does the file in the sandbox catch up?**

It catches up at the worker's next reconcile. In a self-hosted environment, the memory files under `/mnt/memory/` are a working copy kept by `EnvironmentWorker`, the worker class in the Python, TypeScript and Go SDKs. The worker reconciles after tool calls, and no more than once per sync interval, which defaults to 15 s.

Each reconcile runs in both directions: changes made remotely are written to the sandbox's disk, and files that the agent changed are uploaded to Anthropic. To change the pace, set `memory_sync_interval` (seconds, Python), `memorySyncIntervalMs` (milliseconds, TypeScript) or `MemorySyncInterval` (duration, Go). The minimum is 5 s, and shorter intervals cost more memory-store requests.